**Space, money and time: three quantities in Claude tool use**

Building a tool-using agent on Claude Platform means keeping track of three separate things: how many tokens sit in the context window, what those tokens cost, and how long the work takes.

Space is the one that can stop a task outright. The definitions describing each tool consume the context window, and the `tool_result` blocks returned from tool calls accumulate in it. An agent that runs for a long time, with a big toolset or a great many turns, may fill the window while work remains.

Four approaches manage this bloat: tool search, programmatic tool calling, prompt caching and context editing. They are not interchangeable, since each addresses its own source of pressure. A developer should first learn where the tokens go and then select the approach that matches.

Two of them show how the quantities come apart. Prompt caching affects money and leaves space alone. Repeated tool definitions become cheaper on subsequent requests, yet they take up exactly as many tokens in the window as before. Tool search spends time to gain space. It loads definitions only when Claude asks for them, which adds a small delay of one extra lookup turn and greatly lowers baseline context usage. The other two approaches act on results: programmatic tool calling cuts `tool_result` roundtrips, and context editing clears old results from the history.

Because each one handles a different part of the problem, the approaches can run side by side. One long-running agent might load fewer definitions through tool search, spread the cost of the definitions that remain through prompt caching, and drop stale results through context editing as the conversation lengthens.